**Knowing when a pre-run check gave no answer**

Nadia's infrastructure agent runs a check before every tool call, and that check asks a slow internal service. Some days the service hangs. She has been comparing logs by hand to find the calls for which the check never gave an answer.

Her check is a `PreToolUse` hook, a hook on the event before a tool call, in the Claude Agent SDK for TypeScript. Version 0.3.325 added a `system/informational` warning tagged `hook_no_verdict`. It is sent when a `PreToolUse` hook can't run, can't answer or times out without refusing its tool call.

On 0.3.325 or later, Nadia can watch for that tag and raise an alert each time it appears. The warning marks a case in which the hook didn't refuse the call, so she shouldn't read it as a block.